Two editors at the same film studio each open an account with a subtitle generator. The first links the studio's Claude organization for billing. When the second tries, the browser returns to the app with an error.

In Claude Platform OAuth, a Beta Service that can change, this error is `user_profile_already_linked`. On the redirect it has two possible causes. The customer's organization may already be linked to the app through a different user profile, which is the studio's case. Or the user profile may already be linked to the app through a different organization.

The check belongs in two places in the code. A clean redirect doesn't rule the error out, because the token endpoint, `https://auth.claude.com/v1/oauth/token`, also returns it when the profile or organization was linked another way between the approval and the code exchange.